The `system` field and the `tools` field of a Messages API request follow a timing rule during a migration to Claude Opus 5.6. When a migration step alters either one, apply that step in new conversations. Applying it in a conversation that is already running is possible, but you might need to drop the failing blocks. SDK names vary: Ruby spells the first field `system_`, and C# and Go spell the two fields `System` and `Tools`.